**Q: Minimum Claude Code version for the process wrapper? Will older installs complain?**

There are two minimums for routing Claude Code's own processes through a corporate launcher. The `CLAUDE_CODE_PROCESS_WRAPPER` variable requires v2.1.208 or later, and the equivalent `processWrapper` setting requires v2.1.210 or later.

Don't count on older installs to warn you. Versions before v2.1.208 ignore the variable and start every process unwrapped. Versions before v2.1.210 treat `processWrapper` as an unknown key, apply no launcher, and report no error.

For that reason, verify that the running version applies the launcher after you deploy either form. Run `/status` in a session and check the Self-exec entry, which shows the resolved launch command, or run `claude daemon status` from the shell for the same information.